# Two ways Claude Code renews AWS credentials on Amazon Bedrock

Claude Code supports automatic credential refresh for AWS SSO and corporate identity providers when it runs on Amazon Bedrock. Two settings in the Claude Code settings file provide it, `awsAuthRefresh` and `awsCredentialExport`. Each holds a command, but they differ in when the command runs and in what it is expected to do.

## The reactive setting: `awsAuthRefresh`

This command runs only once Claude Code detects that the AWS credentials have expired. Detection happens in one of two ways: locally, from the credentials' timestamp, or remotely, when the API returns a credential error. After the command runs, Claude Code retries the request with the refreshed credentials.

The setting is intended for a command that modifies the `.aws` directory, and a browser-based SSO sign-in is the typical case. During an interactive session the command's output, such as a URL or a code, is visible to the user. Typing input to the command is not possible.

## The proactive setting: `awsCredentialExport`

This command does not wait for an expiry. It runs at session start and on each credential reload, even when the AWS default credential provider chain, the standard lookup that finds AWS credentials, still holds valid ones. That behavior suits an Amazon Bedrock account that requires cross-account credentials different from those the default chain would resolve.

Here the command's job is to print credentials. Claude Code captures what it prints and does not show it. The command has no terminal (TTY) on standard input, standard output, or standard error.

| | `awsAuthRefresh` | `awsCredentialExport` |
| :- | :- | :- |
| Runs | when credentials are expired | at session start and each reload |
| Command's job | modify `.aws` | print credentials |
| Output | shown in interactive sessions | captured, not shown |